Whoever handles the Azure side of Claude's customer-managed encryption keys (CMEK) needs rights to create keys in the Azure Key Vault, assign RBAC roles on it, and create service principals in Entra. The last of these comes with Cloud Application Administrator, Application Administrator, or a custom role that is equivalent. Logging is a separate requirement: Anthropic's operations on the key leave an audit trail only if the vault has a diagnostic setting for the log category named `AuditEvent`.